**`aws_iam_role.transcripts_and_review`**

`aws_iam_role.transcripts_and_review` is the Terraform resource that creates two of the seven IAM roles in the Enterprise Frontier Safeguards (EFS) Amazon S3 setup file for a customer-held bucket on Claude Platform. The resulting names are `anthropic-efs-<role_digest>-transcripts` and `anthropic-efs-<role_digest>-review`. Its `depends_on` lists the bucket policy and `aws_iam_role.anthropic`, the resource for the five retained-data roles, so a destroy of those five removes these two as well.

```hcl
resource "aws_iam_role" "transcripts_and_review" {
  for_each   = local.transcripts_and_review_roles
  depends_on = [aws_s3_bucket_policy.retention, aws_iam_role.anthropic]

  name        = "anthropic-efs-${local.role_digest}-${each.key}"
  description = each.value.description
  # ...
}
```